Review the OAuth values before handing them over, because fixing an error later costs every member a reconnection: an Owner must remove the connector and add it again. The handover for a tunneled MCP server in Claude Enterprise covers the endpoint values, any OAuth client ID, the authentication settings, and the connector URL, which is formed from the MCP server's tunnel hostname and its path. This no-edit rule applies to what the Owner enters in **Tunnel OAuth configuration**.